What keeps other workloads in a Kubernetes cluster away from the pods of a Claude Enterprise MCP tunnel? The proxy won't turn them away, since it doesn't check who is calling, and anything that gets through to it also gets through to your MCP servers. The Helm chart's answer is a NetworkPolicy that denies all ingress to the pods. That protection depends on a network plugin that enforces the policy, so verify enforcement on your cluster.